`implicit: true` marks a particular kind of entry in the Claude API's List Workspaces For Service Account response (`GET /v1/organizations/service_accounts/{service_account_id}/workspaces`). It identifies the service account's implicit membership, which the endpoint returns when the account has no explicit membership in the default workspace. That entry has a fixed position: it is the first entry on the first page of results.